Ingrid's team drafts engineering estimates with Claude Opus 5 on Amazon Bedrock. She used to tune a number that capped how much the model could work through before answering, and she wants some similar influence now that her model takes no such number.

The tool for this is the effort parameter, used together with adaptive thinking. Adaptive thinking is the mode in which Claude decides how much reasoning each request needs, and it is on by default on Claude Opus 5 and Claude Sonnet 5. Combining it with the effort parameter guides how much Claude thinks.

The effort level takes the place of the manual token budget, but it works as soft guidance for Claude's thinking allocation. Ingrid should use `thinking.type: "adaptive"` with the effort parameter and remove `budget_tokens`. Claude Opus 4.7 and later models, including Claude Opus 5, reject `thinking.type: "enabled"` with `budget_tokens` and return a 400 error.